A web page, a document or an incoming message can hold text designed to misdirect a model that is controlling a desktop, for example toward typing in the wrong window or triggering an action with real consequences. Whatever is displayed influences the model in the loop, `claude-sonnet-5-6` for instance. Isolation of the desktop, approval of consequential actions through `confirm`, and distrust of the screen are the defenses. All three should precede any run on more than a throwaway machine with a `BetaAbstractComputerToolset20260801` driver, the Anthropic TypeScript SDK's beta computer toolset.